**Skipping the standard dialog steps for a private OAuth server**

Some deployments should not follow the standard add-connector steps in claude.ai at all. Take a Claude Enterprise MCP tunnel whose OAuth authorization server is internal, or rejects Anthropic through a source-IP allowlist. If the tunnel carries no route to that server, the replacement is setting up OAuth sign-in. If a route exists but split metadata does not, the replacement is setting the **Tunnel OAuth configuration**, an option that the standard steps leave off.